Jonas, a freelance developer comparing Claude models for a recipe-tagging app, divided each test run's total bill by the number of requests he sent. That average per call flatters any model that makes mistakes.

Every Claude API call is billed, including one that gets the task wrong. A model's wrong answers therefore add to the cost of each task that the same model does complete. The fix is to change the divisor: take the run cost, which is the sum of all calls in the run, and divide it by completed tasks rather than by calls.

Claude Academy's August 2026 demo eval shows the effect. Claude Haiku 4.5 had a run cost of $0.0380 over 50 cases and completed 42 of them. Dividing by 50 gives about $0.0008, whereas dividing by 42 gives $0.0009, the cost per completed task that belongs in a comparison.